**New here. What should actually go into a prompt for Claude?**

An effective prompt for Claude does three things:

1. **Sets the stage.** This is the context: the background Claude needs to understand your situation.
2. **Defines the task.** This is the action: what you want Claude to do.
3. **Specifies rules.** These cover the format and style of the answer.

Here is an example that includes all three: "I lead a small sales team, and below are my notes from our weekly meeting. Summarize them for teammates who were absent. Use five bullet points and a friendly tone." The first sentence supplies context, the second names the action, and the third sets the format and style rules.